**`paths` and `document_ids` in browser `file_upload`**

`paths` and `document_ids` are the two ways of naming files for `file_upload`, an optional member of the Claude API's `browser_toolset_20260801`. `paths` are locations on the filesystem of the executor (the code that runs browser calls), meant for deployments where it can read your application's files directly. `document_ids` identify files your application has staged for the browser, meant for deployments where it can't. Your application defines what the identifiers mean. Limit their resolution, as with `paths`, to files staged for the current task.